# Design note: compiling output validators when a Rust MCP client connects

An MCP (Model Context Protocol) tool may declare an `outputSchema`, a JSON Schema for the structured content it returns. The Rust crate rmcp does not validate results against it, so the example Rust chatbot client for MCP does the job with the `jsonschema` crate and prepares its validators at connection time.

**Where the schemas come from.** `session.list_all_tools().await` yields all tools advertised by the connected server. Each carries `tool.name` and an optional `tool.output_schema`.

**What gets built.** One `Validator` is compiled per tool that has a schema. Tools without one are skipped, so they have no entry in the `output_schemas` map, which is keyed by tool name.

```rust
for tool in &rmcp_tools {
    let Some(schema) = &tool.output_schema else {
        continue;
    };
    let schema = Value::Object(schema.as_ref().clone());
    let validator = Validator::new(&schema).with_context(|| {
        format!("Failed to compile output schema of tool {}", tool.name)
    })?;
    self.output_schemas.insert(tool.name.to_string(), validator);
}
```

**No restriction on the root.** `Value::Object` wraps the schema document itself. It does not mean that the tool's output has to be an object. An `outputSchema` root may be any JSON Schema, and the loop adds no check on the root type.

**Dependence on the handshake.** An array-rooted `outputSchema` is a feature of the `2026-07-28` revision. A session opened with rmcp's plain `serve` method gets only the legacy `initialize` handshake, which puts such features out of reach. The design therefore requires opening the session through `serve_with_lifecycle` with `ClientLifecycleMode::Auto` before the tools are listed.